**Timer, token counter or something else: what triggers the budget check?**

*Quick one. Claude Managed Agents session budgets: does the platform sample spend periodically, or should I poll usage and interrupt the session myself?*

The check is tied to model requests. Before every model request, the platform compares the session's consumed list cost with the cap. If the cap has been reached, it pauses that thread instead of making the request, and the session goes idle with `stop_reason: budget_reached`. Since the comparison comes ahead of each request, a thread's final request can be the one that crosses the cap. For enforcing a spend limit, set a budget instead of building a loop that polls usage and sends `user.interrupt`, because the platform's gate already runs before each model request.